**The subprocess model of the Claude Agent SDK**

An application built on the Claude Agent SDK does not run the agent inside its own process. A call to `query()`, in either the TypeScript or the Python SDK, starts a separate `claude` CLI process, and the SDK exchanges messages with it over stdio, the standard input and output streams. The SDK supervises this subprocess. The subprocess owns a shell, a working directory, and session files on disk.

In a container deployment, a request follows this path: the client reaches your application, and your application spawns the `claude` subprocess inside the container. The subprocess then writes to local disk and calls api.anthropic.com over HTTPS.

Each running agent is therefore a long-lived process bound to local state, and that shapes three hosting questions: how to allocate resources, how to persist sessions, and how to scale across tenants.

For resources, the rule is one subprocess per concurrent session. Twelve sessions running at once need twelve `claude` subprocesses, and each has its own process tree and its own transcript file. The working directory is the exception to this separation, because by default every subprocess inherits the working directory of your application.

For persistence, three kinds of state sit on the container's filesystem by default: session transcripts, `CLAUDE.md` memory files, and the artifacts in the working directory. All three are lost when the container restarts, when the deployment scales down, or when the workload moves to a different node.